While reviewing a pull request for a fitness studio's live class app, Dana notices that the caption panel adds event listeners but never removes them. She wants a pattern to point the author to.

The Zoom plugin's React `LiveTranscription` example, in anthropics/knowledge-work-plugins, shows one for the Zoom Video SDK for Web. A single `useEffect` subscribes to two events: `caption-message`, which delivers transcribed text, and `caption-enable`, which reports whether captions are on. The effect returns a cleanup function that calls `client.off` for both events, passing the same handler references that were given to `client.on`.

```typescript
useEffect(() => {
  // handleCaption and handleEnable are defined here
  client.on('caption-message', handleCaption);
  client.on('caption-enable', handleEnable);

  return () => {
    client.off('caption-message', handleCaption);
    client.off('caption-enable', handleEnable);
  };
}, [client, transcriptionClient, interimMap]);
```

The dependency array lists the SDK client, the transcription client and the Map of interim captions.